**SessionStart hooks in Claude Code local and cloud sessions**

SessionStart hooks are setup committed to a repository, and Claude Code runs them in both local and cloud sessions. In the cloud they run each time a session starts or resumes. Two cases are excluded. In an Anthropic-hosted environment, a session with several repositories doesn't load hooks from any repository's `.claude/settings.json`. A cloud thread in a project doesn't run hooks from a repository's `.claude/settings.json` either. In an Anthropic-hosted environment, install dependencies for both cases with a setup script, which the cloud environment runs before Claude starts working.